# Go-live runbook: cutting traffic over to a customer's EFS workspace

Use this runbook when your organization serves a customer on Claude Platform with Enterprise Frontier Safeguards (EFS) and the customer holds their own Amazon S3 or Google Cloud Storage bucket. It assumes that Anthropic approved the customer's user profile and that you registered the bucket with that profile. During the beta, speak with your Anthropic account team before the bucket is attached.

1. **Confirm that the linked workspace exists.** A linked workspace is one tied to the customer's user profile. If your Admin API create call came back with `baa_confirmation_required`, create the workspace in the Claude Console before going further.
2. **Brief the customer on Transcripts.** On Claude Platform, the Transcripts they receive omit four things of yours: the system prompt, tool definitions, MCP server definitions, and output schemas.
3. **Brief the customer on the deadline.** A Safety Case allows 7 days for a response. If they need longer, they must let you know before those days run out.
4. **Run test traffic.** Send test requests through the linked workspace, each carrying the customer's user profile ID. The aim is to confirm that the attach took effect and that objects arrive.
5. **Get the customer's confirmation.** They look in their bucket for the new objects. On Google Cloud Storage, they look in their own folders. Hold real traffic until this step is done.
6. **Switch production requests.** Route them through the linked workspace, and put the user profile ID on every request.

**Watch for:** requests that still go through an unlinked workspace. They are accepted, so a successful response doesn't prove correct routing. That workspace's key, bucket, and retention settings then apply to the customer's data.